Someone diagnosing a CI failure needs to know what the problem looks like, what to check first, which combinations of signals point to which cause, what has caused it before, and when to escalate. Those five needs map onto the outline that Anthropic's On-Call Kit (anthropics/oncall-kit) gives its triage references: "Symptoms · First checks · Correlation table (every row with provenance) · Known causes · Escalation." The fictional merge-queue example in the kit states this outline at its top and follows it.